Newcomers to a home-brewing recipe tool are asked to describe every kettle, fermenter and keg they own before their account is ready. The developer now wants people to register while adding the tool's remote connector in Claude and wonders whether the equipment survey can stay.

Signing in with Claude, a beta service whose behavior can change, puts a clock on this. Claude's request, which asks the tool's authorization server for access to the person's account, lasts 30 minutes. The server records the current time when it saves that request. Sign-up steps for a new account stay short and run in the same browser session. At the end, the server redirects to the request's `redirect_uri` only if it saved the request less than 30 minutes ago. Past that point, Claude refuses the redirect, so the server asks the brewer to connect again from Claude.